**`currency` and `period` in `SpendSummary`**

`currency` and `period` give context to the numbers in the Claude API's `SpendSummary` object, a per-member effective-limit report row. `currency` is the ISO 4217 code of the organization's billing currency and serves as the unit for both `amount` and `period_to_date_spend`. `period` states which period the row's effective limit and spend are reported for. An excerpt from an example row:

```json
{
  "amount": "50000",
  "currency": "USD",
  "period": "daily",
  "period_to_date_spend": "12050.5"
}
```